`preferredNotifChannel` is a key in Claude Code's `settings.json` that selects how notifications reach you. Given the value `"terminal_bell"`, Claude Code rings the terminal bell when there is a notification, for example when a task has finished or a permission prompt is waiting for an answer.

```json
{
  "preferredNotifChannel": "terminal_bell"
}
```